**A new background process each time a hook fires**

When a Claude Code hook script appears as a fresh background process on each run, rather than as one process handling all the runs, the cause is the way background hooks work. Claude Code starts a separate background process for each execution. This applies to async hooks, meaning command hooks whose configuration includes `"async": true`, and it is one of the constraints they carry compared with synchronous hooks.